After upgrading the model behind her brewery's stock-counting assistant from `claude-sonnet-4-6` to `claude-opus-5-6`, a developer starts trimming request settings. The assistant reads keg logs, runs small shell scripts and edits a summary file, and she guesses that a newer model has outgrown the dated header in her HTTP client.

The header has to stay. Those abilities come from the agent toolset of Claude Managed Agents, the built-in tools (such as `bash`, `read` and `edit`) that Claude uses autonomously within a session. The toolset is in beta on every model, so moving between `claude-sonnet-4-6` and `claude-opus-5-6` does not change its status. Requests that use it require the beta header `managed-agents-2026-04-01`, whichever supported model the agent names. She leaves that value in the shared request settings and changes only the model ID.